**Q: Got `adaptive thinking is not supported on this model`. The same payload worked an hour ago against a different Claude model. API bug?**

It isn't a bug. The `thinking` field is the request setting for Claude's thinking, and what each of its values does depends on the Claude model handling the request. A value that one model accepts can be rejected by another.

This 400 error means the model has only extended thinking, which is deprecated. Move to a model that offers adaptive thinking, or use extended thinking until you can. Models also differ when the field is absent: on some, thinking stays off until you set `thinking`.

Before reusing a payload, read `capabilities.thinking.types` from the Models API, which lists the values that a given model accepts.